**Briefing: House Blueprints for Minecraft**

House Blueprints for Minecraft is a plugin that appears in the Claude marketplace on claude.com, where its listing has an "Add to Claude" link. It turns a description of a Minecraft build into a plan. The user tells Claude what they want to build, and the listing's examples are a cottage, a castle and a lighthouse.

*What the user receives.* According to the listing, the plan has these parts:

- a picture
- the list of blocks
- every layer of the build, from the ground up
- a schematic file for Litematica or WorldEdit

*What the plugin includes.* Two components are listed under "What's included". One is Pagespool for Litemapy, which connects to api.pagespool.com. The other is named house-blueprints. Two similar names appear here and refer to different things: Litemapy is part of a component's name, while Litematica is one of the two tools that the schematic file is for.

*Relationship to the game's makers.* The listing carries this notice in capital letters: "NOT AN OFFICIAL MINECRAFT PRODUCT. NOT APPROVED BY OR ASSOCIATED WITH MOJANG OR MICROSOFT." The word Minecraft in the plugin's name therefore identifies the game that the plans are for and does not signal approval from either company.